A pull request to the Anthropic SDK for TypeScript can draw an Important review finding without containing a functional bug. If turning off the pull request's feature leaves some changed behavior in place, that is reported. So is a public name, parameter or option that is new but missing from the pull request's description. Breaking a rule in the repository's `CLAUDE.md` is reported too, with the rule quoted. All three come from REVIEW.md in the anthropic-sdk-typescript repository.